At a logistics firm, the night operations crew wants shipment alerts in Zoom chat, but nobody wants the alerts to look as if a particular employee typed them. They should come from an automated sender.

The match for this is a bot-type Zoom Team Chat integration, as described in the Team Chat get-started guide of the Zoom plugin in Anthropic's knowledge-work-plugins repository. A bot-type integration uses the Chatbot API, and its messages appear as sent by the bot. Its auth is `client_credentials`, and its endpoint family is `/v2/im/chat/messages`.

The crew's developer keeps these pieces together. The `authorization_code` auth and `/v2/chat/users/...` endpoints belong to the other option, the user type on the Team Chat API. The guide warns that a wrong choice of type makes auth, scopes and endpoints all mismatch.